**An idle install and a stalled replacement**

Suppose one install of a Claude Enterprise MCP tunnel handles no requests, and a certificate authority (CA) replacement halted because it hit the limit of two CAs. Neither blocks a revocation. The halted replacement doesn't count as in progress, and the idle install skips the tool call test, as would an install with an expired or revoked CA. Skipping the test doesn't free that install's CA, which stays listed as in use. These exceptions belong to the "Compare and revoke" step, which research preview tunnels follow from release 3.0.0.